**Q: Where do I click to add an integration for Claude in Slack?**

The `config-guide` skill of the claude-tag-troubleshoot plugin gives four steps. They work for a connection (an authenticated link to an external service) and for a preset (a one-click integration template):

1. Open claude.ai → admin settings → **Claude in Slack**.
2. Select the identity profile that should carry the integration.
3. Open **Connections** (or **Presets**) and add the one you need.
4. Complete any provider consent flow if you are prompted.

Step 4 is conditional. An OAuth-based connection such as Google Workspace takes you through the provider's consent flow. After installation, start a fresh Slack thread with @Claude, because the connection takes effect on the next new session.